A warehouse auditing bot in Go has Claude call a stock lookup tool aisle after aisle, and the conversation history grows long with old tool results. The developer's workaround chops off the oldest messages, which throws away what was found in the first aisles.

On the Claude API, the Go SDK's beta tool runner (the helper that runs the tool use loop automatically) offers compaction, which replaces the history with a summary. The call is:

```go
runner.CompactBeforeNextTurn(anthropic.BetaCompactionConfigUnionParam{})
```

It needs its own beta flag, so `anthropic.AnthropicBetaCompact2026_09_04` must be placed in `Betas`. The bot can step the runner with `NextMessage()`, call `CompactBeforeNextTurn` once several aisles are finished, and continue the audit from a summary in place of the full transcript.